**Leaving out `inference_geo`: two possible outcomes**

`inference_geo` (Java, PHP: `inferenceGeo`; C#, Go: `InferenceGeo`) pins where inference runs for an agent on Claude Managed Agents (beta). Omit it from an update to a new model and the agent loses its pin. One exception applies: when the agent lists other agents that have the same pin, the API returns a 400 error instead. Including the pin in the update, as this Python argument does, keeps it:

```python
model={"id": "claude-opus-5-6", "inference_geo": "us"}
```